**Where `inferenceIdpOidc` is deployed**

`inferenceIdpOidc`, which turns on company-account sign-in to an LLM gateway in Claude Code v2.1.347 or later, is deployed with the gateway address in one managed settings file or one device-wide MDM policy. Two cases decide the location. When a device-wide MDM policy for Claude Code already exists, the settings are added to it, because Claude Code then reads `inferenceIdpOidc` only from there. When a policy helper is in use, they are added to the MDM policy or managed settings file that names the helper.